**I keep guessing at the method name. What does the Claude TypeScript SDK call the thing that tells me how big one uploaded file is and what it's named?**

The method is `retrieveMetadata`, on `client.files`. Pass it the Files API file ID as a string and await the result:

```typescript
import Anthropic from "@anthropic-ai/sdk";

const client = new Anthropic();

const meta = await client.files.retrieveMetadata("file_011CNha8iCJcU1wXNR6q4V8w");
console.log(meta.filename, meta.size_bytes);
```

That log line prints the file's name from `meta.filename`, followed by its size in bytes from `meta.size_bytes`. Since the Files API is out of beta, the call goes out with no beta header on SDK 0.119.0 or later. The Files API is not available on Amazon Bedrock or Google Vertex AI.